A finance director has heard a lot about AI tools at work and wants a short, guided introduction, but her month-end calendar leaves only a few open slots. She needs something that takes less than an afternoon and that she can schedule around her existing meetings.

The Virtual Claude Workshop fits that constraint. It is a product experience from Anthropic, presented with Tenex, and it runs for 1.5 hours. Because it is offered on multiple dates, she does not have to clear one fixed time. Several sessions are available, and she picks the date and time she prefers on the form. For her, that means blocking out ninety minutes on a day after the books close and selecting the matching session when she registers.